**Confirming from the terminal that a public tool needs no sign-in**

To verify that a public tool on a lazy-authentication MCP server (one that asks for sign-in only on protected tools) answers anonymously, a developer can have Claude Code call that tool from a single prompt. With the server registered as `authtest` and a public tool named `list_products`, success is a product list and no request to sign in. The command for sending a lone prompt and printing the reply is `claude -p`:

```bash
claude -p "List the products from the authtest server." --allowedTools mcp__authtest__list_products
```